**Q: I'm new to the Claude Agent SDK. I wrote a hook callback, registered it under `preToolUse`, and it never runs. What did I miss?**

The event name is the first suspect: hook event names are case-sensitive, so it must be `PreToolUse`, not `preToolUse`. When any hook callback doesn't fire, check these three things:

1. **Event name.** Confirm both the spelling and the capitalization.
2. **Matcher.** A matcher is the pattern the SDK tests against the event's target, and it has to fit the value that event filters on. For `PreToolUse` that value is the tool name, and for `SubagentStop` it is the agent type.
3. **Turn limit.** See whether the agent hit its `max_turns` limit, because hooks may not fire then.